**Our Claude Enterprise usage numbers look great. Can I show them to leadership as proof of the value we're getting?**

Not by themselves. Breadth signals (how many members use Claude) and depth signals (how much they rely on it) are leading indicators. They tell you that Claude is being used, and they give you something to act on, but they don't tell you what that use produced. A rising count of chats per active member shows reliance, and it says nothing about the results of those chats. To show what the usage is delivering, pair the Claude Enterprise adoption signals with the outcomes of the work itself, and present the two together.